With interleaved thinking, Claude can think between tool calls on the Claude API, and that includes the moment after tool results arrive. Availability depends on the thinking mode of the request. A request that uses adaptive thinking, where Claude sets its thinking allocation dynamically, gets interleaved thinking automatically. A request that uses manual extended thinking gets it only where the model supports it, since support in that mode differs by model.